# The Code of Conduct of the Anthropic SDK for Rust

The Anthropic SDK for Rust gives Rust applications access to the Claude API. Its GitHub repository, anthropics/anthropic-sdk-rust, contains a file named CODE_OF_CONDUCT.md that sets out how people taking part in the project are to treat one another. The text is adapted from the Contributor Covenant, version 2.1.

The document opens with a commitment to provide "a welcoming and respectful environment for everyone who participates in this project." That commitment holds regardless of a person's age, body size, disability, ethnicity, gender identity and expression, level of experience, nationality, personal appearance, race, religion, or sexual identity and orientation. Level of experience appears in that list next to personal characteristics, so a newcomer and an experienced contributor are covered by the same commitment.

Five behaviors are expected of participants. They are to use welcoming and inclusive language, and to respect viewpoints and experiences that differ from their own. When they receive constructive criticism, they are to accept it gracefully. They are also to focus on what is best for the community and the project, and to show empathy toward other community members.

These rules reach every project space. Issues, pull requests and discussions are named directly, and any other communication channel associated with the project is included as well. The Code of Conduct also applies when an individual is representing the project in public spaces.